**How many examples to begin with**

A prompt for Claude does not need a large set of examples in its first version. The number can grow over rounds of testing, with prompt evaluation results deciding what gets added next. If the scores reveal trouble with sarcastic tweets in a sentiment task, for instance, an input/output pair covering sarcasm is the natural addition. Before any of those rounds, the advice is to keep things simple with just one sample input and ideal output, an approach named one-shot prompting.